# What governs a call to Claude in Microsoft Foundry

Claude is available through Microsoft Foundry under two hosting options, named Hosted on Azure and Hosted on Anthropic. Two companies take part in a call made this way, and three questions follow from that: whose terms apply, what Anthropic learns about the caller's account, and where retention is set.

**Terms.** Anthropic's data use terms apply to calls to Claude through Foundry. They are set out in the Commercial Terms of Service and the Data Processing Addendum, both published under anthropic.com/legal. Microsoft's terms apply as well, because they cover your use of Foundry. A customer that has negotiated an agreement with Anthropic covering Foundry should read that agreement instead of the two standard Anthropic documents.

**Account identifiers.** Microsoft passes identifiers for your Azure account to Anthropic with every Foundry call. Among them are the tenant, the subscription, and the Foundry resource that received the call.

**Retention.** The Azure subscription is the unit of configuration: Anthropic sets what it retains from Foundry calls for each subscription. An organization that runs Claude from two subscriptions should therefore ask about each of them. Either of two contacts can take a question about a subscription's retention settings, namely your Anthropic account team or your Microsoft seller.

These points hold under Hosted on Azure and under Hosted on Anthropic alike.